A city parks department built a trail-conditions bot and a permit helper on the Claude API. To divide the bill, staff currently split it in proportion to website visits, which nobody trusts.

The Usage and Cost Analytics API can restrict a read to particular credentials: `api_key_ids[]` limits it to chosen API keys, and `workspace_ids[]` limits it to chosen workspaces. Either filter should be applied to both `GET /v1/organizations/analytics/usage` and `GET /v1/organizations/analytics/cost`.

The filters only isolate a project whose separation already exists. If the trail bot and the permit helper send requests with one shared key, their traffic is blended, and filtering on that key returns the mixture. Giving each tool its own key or workspace is then a prerequisite for measuring them apart. A Claude Enterprise organization can't split by API key or workspace, so these reads don't apply there.